Amazon Bedrock's preserved thinking listing lacks five models that Amazon Bedrock (bedrock-runtime) includes: Claude Fable 5.2, Claude Mythos 5.2, Claude Mythos 5.1, Claude Opus 5.6, and Claude Sonnet 5.6. What remains is Claude Fable 5.1, Claude Opus 5.5, Claude Sonnet 5.5, and Claude Haiku 5.5. Both listings are for the Messages API, where preserved thinking determines which thinking blocks from earlier turns a model can use.